An insurer's developer fixed the claims-summary plugin to one version with a script that ran before November 8, 2026. He assumes that edits saved by administrators in claude.ai will sit unserved until he picks them.

That assumption is unsafe. In the Claude Enterprise Plugins API, choosing a version pins an organization-owned plugin to it, and a pin set through the API before November 8, 2026 should be treated as set in claude.ai. Under such a pin, a version an administrator saves in claude.ai might become served without anyone choosing it, if the newest version before the save was the served one or one waiting for its content scan.

To replace the old pin, he uses the API to set the version he wants served: `POST /v1/organizations/plugins/{plugin_id}` with that version as `served_version_id`. The already served version is fine to send.